**What `validate_repository` can and cannot reach**

`validate_repository`, in the Plugins API for Claude Enterprise, reads a plugin marketplace repository anonymously and only from public repositories on github.com. Pointed at a private repository, it reports that repository as not found. Validation may also say that a GitHub sign-in is needed, using the report code `marketplace_repo_sign_in_required`. For a repository that is private, or that lives on any host besides GitHub, zip the marketplace directory and send the file to `validate_archive`, which returns the same kind of report.